**Q: I heard Kepler can evaluate a new Claude release the same day it ships. Accurate?**

That matches Anthropic's April 30, 2026 article, which says that Kepler benchmarks a new model version within hours of Anthropic shipping it. Kepler, a startup that builds verifiable AI for financial services, runs its workflows as a multi-stage pipeline. From the benchmark the team knows exactly which stages improve, which regress and which need prompt adjustments. Model upgrades are among the changes that Kepler tests against thousands of cases before production, using automated pipelines that compare Claude's output with known-correct answers at every stage.